A university teaching assistant, Tomás, is preparing a lab session and wants to show students a very small example of how a helper's identity, permitted tools and instructions can be written down in one text file. Long examples would lose the class.

He picked `.claude/agents/test-agent.md` from the anthropics/claude-agent-sdk-python repository, the home of the Claude Agent SDK for Python. This agent definition file is Markdown in two parts. It opens with front matter, a block of fields between two `---` lines, holding `name`, `description` and `tools`. Here the name is `test-agent` and the tools value is `Read`. A Markdown body follows with the agent's instructions, which tell it to give a brief, helpful answer when asked a question.

The whole file fits on one slide:

```markdown
---
name: test-agent
description: A simple test agent for SDK testing
tools: Read
---

# Test Agent

You are a simple test agent. When asked a question, provide a brief, helpful answer.
```